# Troubleshooting: Slow Turns in a Long Claude API Agent Session

## Symptom: one turn late in the session is far slower than its neighbours

**Likely cause.** If the application uses compaction, check whether the slow request is the one that triggered it. Compaction replaces older turns with a summary that the model writes on the server. Producing that summary is a generation in its own right and takes time. When compaction is triggered at a token threshold, the request that crosses the threshold writes the summary first, so the user on that turn waits for it.

**Fix.** Change which turn does the waiting. Check the compaction documentation for an on-demand form. Where one is offered, send a separate request in the background while the context still has room. That request returns the summary, and no turn is held up.

**Verify.** After compaction the model sees a summary where the older turns were. Test on your eval, the set of tasks used to check quality, that it still recalls what the task needs.

## Symptom: the session is slow because the agent makes many small lookups

**Likely cause.** The tools return small pages or take one ID at a time, so a heavy task needs many model calls.

**Fix.** Enlarge the pages, or let a tool accept several IDs at once. Larger results mean more input tokens and a context that grows sooner, so balance those against the calls saved.

## Symptom: the loop sits idle while a tool runs

**Likely cause.** A slow tool is on the path the user waits on.

**Fix.** Cache repeated lookups, set timeouts, and take the tool off that path if the task permits. For a slow custom tool, consider async tools, where the application responds to the call immediately and Claude keeps working while the tool executes.